`entry.id()` is the value to use as the local file name when Anthropic Java SDK code saves a downloaded Managed Agents session file, where `entry` is an item from the session's file list. Leave `entry.filename()` out of the path, since the agent or the uploader picked that name. `Files.createDirectories(Path.of("session_files", session.id()))` provides a directory for each session.

```java
var outDir = Files.createDirectories(Path.of("session_files", session.id()));

try (var download = client.files().download(entry.id())) {
    Files.copy(download.body(), outDir.resolve(entry.id()), StandardCopyOption.REPLACE_EXISTING);
}
```